Reviewing a colleague's workbook late on a Thursday, finance manager Ingrid sees Claude name a problem cell, Triangles!K47, in the Excel sidebar. She starts flipping through tabs and scrolling to row 47 to find it, and she is tempted simply to accept the suggested fix.

Claude for Excel makes the lookup a single action. When Claude flags a sheet reference such as Triangles!K47 in the sidebar, Ingrid can click the reference and Excel jumps to that cell. She should look before she agrees to any change: first at the formula in the cell, then at the pattern around it. In Claude Academy's reserve review example, K47 holds a hard-coded 0.987 while every other cell in column K pulls from a table on Methodology!B14, which is the kind of mismatch that checking the neighboring cells confirms.